Henrik's bank uses Microsoft Entra ID, and he has switched Claude gateway sign-in to access tokens. He now looks for the place to say that the token is meant for the gateway's server app.

With Entra ID the scopes decide the audience. In Claude Desktop on 3P, Henrik edits `scopes`, a space-separated string in the `inferenceGatewayOidc` object. Access-token mode (`bearerTokenType` set to `access_token`) needs the API scope of the gateway, proxy or server added there:

```json
{
  "clientId": "<client-id>",
  "issuer": "https://login.microsoftonline.com/{tenant-id}/v2.0",
  "bearerTokenType": "access_token",
  "scopes": "api://<server-app-id>/.default"
}
```

In this mode the app adds `offline_access` itself unless `appendOfflineAccess` is turned off. The `resource` attribute also concerns audience, but it stays unset for Entra ID.